If a coordinator caps fetched text at 50000 tokens and a roster agent sets a different cap, the roster agent's number is the one it uses. Multiagent sessions in Claude Managed Agents pick a single value here, looking at the agent itself, then its caller, then the coordinator. Search location resolves by the same order, and `{"type": "self"}` roster entries go with the coordinator. Domain lists are combined across agents, but this fallback is what applies to `max_content_tokens` and `user_location`.

```json
{
  "type": "web_fetch",
  "name": "web_fetch",
  "enabled": true,
  "max_content_tokens": 50000
}
```